**Reusing a Console admin key for Enterprise analytics**

*We use both the Claude Platform and Claude Enterprise. My `sk-ant-admin01-...` key already pulls Claude Code metrics, and both analytics APIs are listed under the Admin API reference, so the same key should cover both, shouldn't it?*

It won't. That key is a Console Admin API key, and it cannot call the Claude Enterprise Analytics API. The shared spot in the Admin API reference is misleading here, because the Claude Code Analytics API and the Claude Enterprise Analytics API are separate APIs.

Since you run both products, provision both keys. Keep the Console Admin API key for the Claude Code Analytics API, and have your Enterprise primary owner create an Analytics API key in claude.ai for the Claude Enterprise Analytics API. Each API then returns its own data.